**Practice problems with answers: older targets for a self-hosted Claude Managed Agents rollback**

An upgraded deployment can return to its earlier release by redeploying that release on the migrated database or by restoring the database backup. Decide what each operator should do.

**Problem 1.** The target is 0.18.0. One agent started a dynamic workflow run yesterday, and the run failed. Will a redeploy work?

*Answer.* No. Releases 0.18.0 and earlier refuse the database after any dynamic workflow run has started, including a failed one. The operator has to restore and gives up all data written since the backup started. Setting `workflows.enabled` to `false` before that run would have prevented it.

**Problem 2.** The target is 0.16.x, sandboxes run on Google Kubernetes Engine (GKE), and the cluster is no longer on GKE 1.35. Does a restore get around the limit?

*Answer.* No. A return to 0.16.x or earlier is allowed only while the cluster is still on GKE 1.35, whichever method is used.

**Problem 3.** The target is 0.16.x, and the old release accepts the database. Are existing sessions safe, given that a redeploy keeps every record?

*Answer.* Not necessarily. Sessions that the new release served can fail or end after the redeploy and can lose their `/workspace` files. The operator must also leave `limits.max_event_read_bytes` and `limits.max_model_request_bytes` out of the old files, since 0.16.x and earlier don't start with either one.

**Problem 4.** The target is 0.17.0, and client applications send the `self-hosted-2026-12-01` beta. When should that change?

*Answer.* While the clients are stopped. Releases 0.17.0 and earlier can refuse that beta, so it should be removed from the clients.